**Withdrawing listing edits before a reviewer approves them**

An author who submits a new description for a published remote MCP server in the Claude connector directory, and then spots a mistake, can still discard the submitted edits as long as no reviewer has approved them. This works because editing has two steps in the developer portal dashboard: saving work on the submission detail page as it progresses, and then submitting it for review. From submission until approval, the dashboard shows the edits as pending changes.